Profit and loss, sales, receivables and payables from MYOB Business can be viewed within a Claude conversation, with plain-language summaries and clear tables, according to a Claude marketplace listing. The access described there is read-only, and the listing calls the view fast. The integration that offers this view is MYOB MCP, published under the MYOB listing and marked as currently in beta.